**Q: All the Python samples I learned from build the agent with `client.beta.agents.create`, so I took that to be the preferred approach for Claude Managed Agents. Is it?**

It works, but the recommendation is different. Define your agents and environments as files under version control and sync them with `ant apply`, a command in the `ant` CLI. The CLI then handles creating and updating them, while your Python code stores the agent ID and passes it to `client.beta.sessions.create`.

Creating them in code with `client.beta.agents.create` and `client.beta.environments.create` is meant for situations where you have to provision programmatically. If yours is one of those, run the agent's create call during setup and keep the returned ID, because agents persist and shouldn't be created per request.